**`BetaAbstractBrowserToolset20260801`**

`BetaAbstractBrowserToolset20260801` is the base class for a browser toolset driver in the Anthropic Python SDK. A subclass forwards its options to `super().__init__` and overrides the members its backend supports:

```py
from anthropic.tools.browser import (
    BetaAbstractBrowserToolset20260801, BetaBrowserNavigateResult, BetaToolsetCallContext,
)
from anthropic.types.beta import BetaBrowserNavigateInput

class MyBrowser(BetaAbstractBrowserToolset20260801):
    def __init__(self, backend, **options):
        super().__init__(**options)
        self.backend = backend

    def navigate(self, context: BetaToolsetCallContext, input: BetaBrowserNavigateInput) -> BetaBrowserNavigateResult:
        page = self.backend.goto(input.url, input.tab_id)
        return BetaBrowserNavigateResult(url=page.url, status=page.status, title=page.title)
```

This excerpt omits `_browser_state`, which every driver also implements. Members left un-overridden are sent to the API as `enabled: false`. The `input` argument is a parsed `BetaBrowser<Member>Input`, and its docstring is that member's contract.